**Q: Before I approve an install, which server does the Windsor.ai for Organic Traffic plugin talk to?**

The plugin includes a connector called Windsor Organic Traffic, and that connector connects to `mcp.windsor.ai`. Note that the connector's name is slightly different from the plugin's own name, Windsor.ai for Organic Traffic, as it appears in the Claude marketplace. During setup, the plugin's organic-traffic-get-started skill has you sign in to the Windsor.ai organic traffic MCP (Model Context Protocol) server and connect data sources such as Google Search Console and Google Analytics 4.